The base tools of a shopping agent in the anthropics/commerce-agents reference are the ones it has regardless of which flows are added. They are `load_skill`, `get_cart`, `add_to_cart`, `update_cart_item`, `remove_from_cart`, `get_preferences`, `get_fulfillment_options`, `checkout` and `present_suggestions`. One more tool, `present_disclosure`, joins them only when `enable_disclosures` is set. The commerce-builder command `/add-commerce-flow` lists these alongside the tools specific to each shopping flow.